Because a run picks up from whatever already sits in `outputs/`, every trial should be given its own fresh run folder. Symbolic links and hidden files are ignored, so input files must be real copies placed in the folder. The full path to the folder is also restricted to letters, digits and `. _ - /`. These rules come from the README for Clinical Trial Forecast, the skill in Anthropic's `anthropics/life-sciences` repository that forecasts a registered trial's probability of success.